**Q: We have months of Claude Code usage charts built on Console data. When we cut over to Claude Enterprise, does that history come along, and will my reporting script keep working?**

No on both counts. Analytics do not migrate from Claude Console: the Enterprise organization begins with a fresh reporting history. Export any Console analytics that your historical dashboards need before cutover.

Your script will need a new credential too. The Enterprise organization's Analytics/Admin API requires an API key created in that Enterprise organization, and Console keys don't carry over.

One gap to plan for: traffic that stays on Console API keys, such as CI, continues to appear only in Console reporting and won't show up in the Enterprise numbers.